**Q: I've worked with the Compliance API for a while. I assumed that to read one web-started Cowork session's transcript, I'd call the sessions path with just the session ID on the end. Is that right?**

Not quite. The transcript endpoint ends in `/messages` after the session ID:

```
GET /v1/compliance/apps/sessions/remote/{session_id}/messages
```

Replace `{session_id}` with the ID of the session you want, and the call returns that one transcript. It covers Cowork sessions started on claude.ai web or mobile. The shorter path, `GET /v1/compliance/apps/sessions/remote`, is the one that lists sessions. Both came with the beta that Anthropic announced on August 3, 2026, for Claude Enterprise organizations.